**"How do you want to sign in?" on the Enterprise plan**

On Claude's Enterprise plan, the **How do you want to sign in?** dialog box, which offers **Continue with Claude** for MCP connectors using the beta Claude sign-in option, appears in one place only: the connector's test page. Enterprise users adding the connector elsewhere don't see it. A developer who wants to reach Enterprise organizations should therefore support auto-connect in addition to the sign-in option.